Event listings for a city guide are verified by a Claude research agent. Most checks finish cheaply, yet a handful wander through many searches and dominate the invoice. The maintainer plans to let a frontier model hand these routine checks to cheaper worker models and intends to judge the change by the invoice alone.

Routine work with a long cost tail is one of two situations in which this orchestrator strategy came out ahead in Anthropic's measurements, on an easy slice of BrowseComp with earlier models. The result has a limit: it covers only problems that the delegated configuration answered correctly in every run, so it does not settle accuracy on a full mix of tasks.

The maintainer should therefore measure first, for accuracy as well as cost. That means sampling real listings, writing an outcome check for each, and recording the score beside the cost per task for both the delegated and single-model setups.